`memory_version_id` is a read-only String attribute of the `anthropic_beta_bedrock_memory` data source in the Anthropic Terraform provider. It gives the ID, in the form `memver_...`, of the memory version that holds the memory's current content. Memory versions carry no flag marking the latest one, so the way to identify it is to compare version IDs with this attribute.

```hcl
data.anthropic_beta_bedrock_memory.example.memory_version_id
```